Anthropic's guide "The AI Investment Firm" gives wealth management firms and financial advisors four places to start with Claude: client review prep, portfolio reporting, meeting notes, and follow-ups. The distinctive process it names is a brief on each household before the meeting. That brief is drawn from holdings, the financial plan, and the CRM (customer relationship management system).